**A newer version appears, and someone panics**

The security engineers at a smart-lock maker, a verified organization, use Claude Mythos 5 to review pairing protocols. When a teammate notices a higher version number, the chat fills with worry that their review tool could stop working next week.

The lifecycle facts say otherwise. Claude Mythos 5 was released on June 9, 2026, and its status is Active (verification required). Its retirement will come no sooner than June 9, 2027, which is an earliest possible date and not a scheduled shutdown.

The teammate is right that it has been succeeded: Claude Mythos 5.2 is the current Mythos model. Anthropic publishes a migration guide covering what changes when moving from Claude Mythos 5 to Claude Mythos 5.2. The team can keep calling `claude-mythos-5` today, read that guide, and schedule the move ahead of June 9, 2027.